Priya runs finance for a small translation agency, and she has asked the developer for "the price of one word through Claude" so she can put a single number in her budget sheet. A single number won't describe the bill. Claude models are billed by the token, a piece of the text that models process, and there are two separate rates: one for input tokens and one for output tokens. Each rate is quoted per million tokens.

Her sheet therefore needs two rate columns for every model under consideration, one for input and one for output. She fills them from Claude's pricing page, which carries the rates that apply today. For the token counts to multiply those rates by, the developer reads the `usage` block included in every Messages API response instead of estimating from the text.